How detailed should a design prompt be to displace a cream-and-serif default? A working one covers mood, structure, type and color. Mood: cold monochrome, running from pale silver-gray through blue-gray to near-black over the whole page, with no bright accents. Structure: horizontal sections inside a centered max-width container, with margins that feel generous. Type: square, angular sans-serif letters spaced wider than usual. Color: five hex values to stay within (`#E9ECEC`, `#C9D2D4`, `#8C9A9E`, `#44545B`, `#11171B`). Those are the contents of Anthropic's example spec for Claude Opus 4.8, a desktop landing page for the AEFRM supplement brand.